**New to all this. To get money into a Circle agent wallet, do I have to buy ETH for gas too?**

According to the description of the fund-agent-wallet skill in the Circle Skills plugin, you don't. It states that payments are gas-abstracted, so users can pay with USDC only and no ETH is required. The skill funds a Circle agent wallet with USDC through the `circle` CLI (command-line interface). It covers two top-level paths for funding, and one of them is a fiat on-ramp, meaning that you buy USDC with USD. Circle Skills, which contains fund-agent-wallet, is listed in the Claude marketplace on claude.com.